**How to move a Claude Haiku 4.5 classifier to Claude Sonnet 5.6**

A Messages API classifier on Claude Haiku 4.5 that never sends a `thinking` field gets its labels without any thinking. Point that request at `claude-sonnet-5-6` and it succeeds, but it now runs with thinking, the reasoning the model does before it answers. No error announces the difference. The same holds for requests coming from Claude Sonnet 4.6, Claude Sonnet 4.5 and Claude Sonnet 4.

Classifiers are among the workloads that Anthropic recommends moving to Claude Sonnet 5.6, along with coding, agents and documents. Chat and support is the category to test first, since replies can start later. For the classifier, make four changes:

1. **Choose adaptive thinking.** Send `thinking: {"type": "adaptive"}`, or keep leaving the field out.
2. **Begin with `low` effort.** Effort is set in `output_config`. At `low`, Claude Sonnet 5.6 does less thinking and can skip it on simpler requests. It also checks its work less.
3. **Add output room.** Thinking consumes output tokens, so increase `max_tokens` by about 1,024 for a classifier at `low` effort. The field is `maxTokens` in Java and PHP and `MaxTokens` in C# and Go.
4. **Handle thinking blocks.** A response can open with a `thinking` block, so select content by `type`.

If the old limit was 256, the Python call becomes:

```python
client.messages.create(
    model="claude-sonnet-5-6",
    max_tokens=1280,  # 256 + 1,024
    thinking={"type": "adaptive"},
    output_config={"effort": "low"},
    messages=[{"role": "user", "content": "..."}],
)
```

The SDK requires streaming once the limit is greater than 21,333, and 1,280 is far below that. Chat and support code adds the same 1,024 or so, while coding, agent and document code adds about 16,000.